A backend developer at an online auction house hears that bidders cannot get into the live preview room, which runs on Zoom's Video SDK. He suspects the credential that the app presents on entry, but he is unsure what to verify.

The third step of the Video SDK triage intake in the Zoom plugin for Claude is titled "Auth (Signature/JWT)", and it covers that credential with two checks.

The first check is where the signature/JWT is created: the intake says to confirm that it is generated server-side. The second check applies if joins fail: confirm the expiry and clock skew, which is a difference in time between clocks. Since failed joins are his symptom, both checks apply. He confirms that his server produces the token, then looks at when it expires and whether the clocks involved disagree.